**Invoking `powershell` in the Claude Code `statusLine` setting**

Starting the `command` value with `powershell` makes Claude Code on Windows use a PowerShell script as its status line, the customizable bar at the bottom of the interface. The entry goes in settings.json, with forward slashes in the script path:

```json
{
  "statusLine": {
    "type": "command",
    "command": "powershell -NoProfile -File C:/Users/username/.claude/statusline.ps1"
  }
}
```

Claude Code routes status line commands through Git Bash when it is installed and through PowerShell otherwise, and this form works in both cases.